**Questions and answers: old model pins during an `anthropic` Python SDK 1.x upgrade**

*A call sets `top_p` and names a model that its platform has retired. Which problem comes first?*

The model. That call needs a replacement before anything else, and the replacement determines whether `temperature`, `top_p` or `top_k` can remain in the request.

*Is retirement the same on every platform?*

No. Amazon Bedrock and Google Cloud Vertex AI set their own retirement schedules, so check the platform that the call uses. Older models that those two platforms still serve accept the three sampling parameters on API version `2023-06-01`.

*Which replacement lets the setting stay?*

On `2023-06-01`, the Claude 4.6 / 4.5 line accepts the parameters: Opus 4.6, Sonnet 4.6, Haiku 4.5 and Opus 4.5. Opus 4.5 qualifies only until it retires on 2027-01-22.

*What if the replacement is a newer Sonnet or Haiku model?*

A tuned value cannot carry over. Claude Sonnet 5.6, Claude Sonnet 5.5, Claude Sonnet 5 and Claude Haiku 5.5 each reject any non-default `temperature`, `top_p` or `top_k`.

*Our script calls `client.completions.create(model="claude-2.1", ...)`. Would staying on SDK 0.x keep it working?*

It would not. Retired models such as `claude-2.x` and `claude-instant-*`, which Text Completions code usually pins, return a 404 under any SDK version. SDK 1.x also removes Text Completions, so the call is ported to `client.messages.create()`. A model that is still served can be kept in the port. When the model is retired, `claude-opus-5-6` gets the code running, and prompts written in the completions era then need validating against that model.